**Discovery, the first step of Agent Skills support**

Discovery is step 1 in adding Agent Skills support to an agent. At session startup, the agent finds all available skills and loads their metadata. The directories it scans depend on its environment, but most locally-running agents cover at least two scopes. The project-level scope is relative to the working directory and holds skills specific to a project or repository. The user-level scope is relative to the home directory and holds skills available across all projects for a given user.